**Can a streaming, structured-output Claude app use MCP on Google Cloud?**

Consider an application that streams responses, needs structured results and connects to tools over MCP. On Claude Models on Google Cloud (Anthropic managed), where Anthropic runs the Claude API and Google Cloud controls access, every piece is present. The MCP part relies on beta features, namely the MCP connector and client-side MCP helpers, and the tool runner is beta as well. The remaining pieces carry no beta label: structured outputs with strict tool use and typed helpers, message streaming with fine-grained tool streaming, and the forced, parallel and programmatic forms of tool calling. Check each feature page for supported models.